The `/effort` slider in Claude Code includes an **Ultracode** toggle. Ultracode is the setting that has Claude plan a dynamic workflow, a script orchestrating many subagents, for each substantive task in the session. With the slider open, pressing `Tab` flips the toggle and pressing `Enter` applies the change. The toggle isn't always present: the slider offers it only when ultracode is available.